**We're adding a settings screen where users pick the advisor model. Should a change apply immediately to the open chat?**

Apply it to the next new conversation. For the Claude API advisor tool (beta `advisor-tool-2026-03-01`), the recommended pattern is to set `caching` once and to change or remove the advisor only when a fresh conversation begins.

The reason lies in the history. Removing the tool, or changing its `model` or `caching`, edits `tools`, and that edit invalidates the thinking blocks the open chat already contains. Where the history-editing check is enforced, as it is for every account on Claude Opus 5.6, Claude Sonnet 5.6, Claude Fable 5.2 and Claude Mythos 5.2, the request returns a 400 unless `thinking.block_binding.prefix_mismatch_behavior` is `"drop_block"` (beta `thinking-binding-controls-2026-08-01`) from that request onward.